Seeing "Not available in this app" in a Claude Mobile app, or "Not available in a mobile browser" on a phone or tablet, means the organization has blocked that route to the work account. The text may differ in Claude Duet. The person remains signed in, with the option to log out or move to a personal account or another organization. No advance notice goes out, which leaves the warning to admins. Both messages come from the Mobile app restriction setting on Team and Enterprise plans.